# RNA and protein side by side in the totalVI CITE-seq workflow

CITE-seq data has two modalities, the transcriptome and protein surface markers read through antibody-derived tags. The totalVI reference in the scvi-tools skill of Anthropic's Bio-Research plugin handles them in parallel after training, and the table compares the two tracks.

| | RNA | Protein |
|---|---|---|
| Position in the output of `get_normalized_expression` | First | Second |
| Values | Normalized expression | Denoised expression |
| Storage | `adata.layers["totalVI_normalized"]` | `adata.obsm["protein_denoised"]` |
| Differential expression | No `mode` argument | `mode="protein"` |
| Annotation | Named marker genes | Mean per cluster |

One call on the trained model supplies both sets of values:

```python
rna_norm, protein_denoised = model.get_normalized_expression(return_mean=True)
adata.layers["totalVI_normalized"] = rna_norm
adata.obsm["protein_denoised"] = protein_denoised
```

Differential expression between Leiden clusters "0" and "1" uses the same method for both, and the protein version differs by a single argument:

```python
de_rna = model.differential_expression(groupby="leiden", group1="0", group2="1")
de_protein = model.differential_expression(groupby="leiden", group1="0", group2="1", mode="protein")
```

Cell type annotation draws on both tracks. On the RNA side, the reference lists marker genes for five populations: T cells (CD3D, CD3E), CD4 T cells (CD4), CD8 T cells (CD8A, CD8B), B cells (CD19, MS4A1) and monocytes (CD14, LYZ). The protein side has no such dictionary. Every protein whose name contains CD3, CD4, CD8, CD19 or CD14 is selected by substring match, and its denoised values in `adata.obsm["protein_denoised"]` are averaged within each Leiden cluster.